`user_usage_report` and `user_cost_report` in the Claude Enterprise Analytics API omit recent usage and cost that has no user. This is the activity from the most recent hours that appears as `product: null`, meaning not attributed to a known product, in reports grouped by `product`. A later data refresh assigns it a product, and also a user if there is one.